On his first day with a video calling prototype, a junior engineer at a recruiting startup finds that the object he uses to turn on the camera is undefined. He fetched it near the top of his file, before connecting to the call.

The Zoom plugin's guide to the Zoom Video SDK for Web calls this the number one mistake. `getMediaStream()` must never be called before `join()` completes, because the media stream is only available after the join.

```javascript
// WRONG - stream will be undefined!
const stream = client.getMediaStream();
await client.join(...);

// CORRECT - get stream after join
await client.join(...);
const stream = client.getMediaStream();
```

The client is a singleton, meaning that repeated calls to `ZoomVideo.createClient()` return the same instance. The stream is obtained from that client, so he moves the call below the awaited join.